Settling ownership is one of the habits that a single agent shared by many teams needs, according to Anthropic's single-agent-loop-kit. Teams following Step 5, Upkeep, do not have to draft the arrangement from nothing. Under the heading "Settle who owns what", the instruction is to copy a template into the repo and then adapt it, and that template is `templates/CONTRIBUTING-skills.md`.